**Finding your way around the rearranged Claude Tag settings**

Elena looks after her company's workspace tools and keeps a cheat sheet for managing what Claude can reach from Slack. In mid-October the layout stops matching her notes, and on the Roles page she cannot immediately spot the roles made for channel managers.

The Claude Code 2.1.302 release of October 16, 2026 reorganized both places. In Claude Tag admin settings, Claude's access was split into four tabs:

- Bundles
- Connectors
- Skills and plugins
- Channels

On the Roles page in organization settings, the roles created for Claude Tag channel managers were grouped in a collapsed section below the organization's own roles. Elena finds them by scrolling past her organization's roles and expanding that section, then updates her cheat sheet with the four tab names.